**How plugin agents are invoked in Claude Code**

Agents in a Claude Code plugin are subagent definitions stored as Markdown files in the plugin's `agents/` directory. Anthropic's `plugin-structure` skill, part of the plugin-dev plugin, describes two ways they come into use. A user can invoke an agent manually. Alternatively, Claude Code selects the agent automatically, basing its choice on the context of the task at hand.